Farid worries that a list of values he is about to type by hand into Anthropic's Python SDK will go stale when the API changes, and that nobody will notice. His helper also returns a tool definition, and he must choose its return type.

The SDK is mostly generated from an OpenAPI spec, and the CLAUDE.md guide in anthropics/anthropic-sdk-python prefers generated types to hand-written copies. Lists are derived from generated types and pinned with a tripwire test, a test that fails when code generation adds something the code misses; `test_binary_media_types_track_generated_api_types` is the guide's example. A helper returns the concrete generated param type, as in `to_dict() -> BetaToolParam`, so that a spec change becomes a type error.

If Farid defines a discriminated union, he marks it with `UnionDiscriminator`, as the generated models do.